**Max page size for listing compliance roles?**

*Can I set limit=5000 and get everything at once?*

That value is out of range. On the Claude Compliance API's List Compliance Roles endpoint, `GET /v1/compliance/organizations/{org_uuid}/roles`, the `limit` query parameter caps the number of results, and it accepts values from 1 up to 1000. It is optional: leave it off and the default of 500 applies. To request the largest page allowed:

```bash
curl "https://api.anthropic.com/v1/compliance/organizations/$ORG_UUID/roles?limit=1000" \
    -H 'anthropic-version: 2026-10-21' \
    -H "Authorization: Bearer $ANTHROPIC_COMPLIANCE_API_KEY"
```

When `has_more` comes back `true`, more roles remain, and you retrieve them by sending the response's `next_page` token as the `page` parameter.